**Why is there a fingerprint comparison after revoking a Claude Enterprise MCP tunnel setup token, and does everyone have to do it?**

Revoking a setup token doesn't remove any certificate authority (CA) that the token added, so you need to check what's still on the tunnel. For each token, do this once:

1. Have an Owner revoke it under **Setup tokens** on the tunnel's page, if that hasn't happened yet.
2. Print the CA fingerprint of each install of the tunnel.
3. Ask the Owner to compare those fingerprints with **Certificates** on the tunnel's page.

A forward proxy's CA isn't expected among them. If no setup token was ever created for the tunnel, you skip these steps.